**Tracing a rule event to its credential**

Some Claude Tag rule events in the Activity Feed carry no Bundle credential ID, yet the credential can often be traced. Start from the event's `rule_id` and search for a matching `ccr_agent_proxy_rule_created` event, which exists only if it was recorded. Its `injected_credential_id` names the credential. That ID may since have changed, for example through a secret replaced outside the Claude Tag API (beta, Claude Enterprise only). When it appears as `previous_credential_id` on a later `ccr_agent_proxy_credential_rotated` event, take the new `id` from that event's `credential_id`.